Part of a knowledge worker's day may take place in web apps, the tools used through a browser. To have Claude drive those web apps as part of the multi-step work delegated through Claude Cowork, the person uses Claude in Chrome, which is what carries Cowork over to browser-based tools.